# Decision guide: which devtools to use for the Claude Office add-in on Windows

Use this guide when you need the console or network tab of the Claude Office add-in on a Windows machine. It follows the debug command in Anthropic's `claude-for-msft-365-install` plugin. The add-in is drawn by a WebView, a browser engine embedded in Office, and the right tool depends on which engine that is.

**Question 1: Which engine is Office using?**

- Current Microsoft 365 on Windows 10/11 with the WebView2 runtime installed gets Chromium. This is the common case. Go to Question 2.
- Older perpetual Office, or a machine without the WebView2 runtime, may still be on IE11/Trident. Go to Question 3.

**Question 2 (WebView2): Does right-clicking inside the task pane show Inspect?**

- Yes: click **Inspect**. Nothing has to be enabled beforehand.
- No: install **Microsoft Edge DevTools Preview** from the Microsoft Store. It shows all WebView2 targets that can be attached to, and Office add-ins are among them. Start it, find the add-in's URL, and click that entry to attach.

**Question 3 (IE11/Trident, legacy Office 2019/2021 perpetual): Does IEChooser list the add-in?**

Open PowerShell as an administrator and run IEChooser:

```powershell
& "C:\Windows\SysWOW64\F12\IEChooser.exe"
```

- The add-in's page is in the list: pick it.
- The list is empty: the task pane has not been opened yet. Open it, then refresh IEChooser.

Microsoft's walkthrough for the Edge Chromium route is at https://learn.microsoft.com/en-us/office/dev/add-ins/testing/debug-add-ins-using-devtools-edge-chromium.